**What comes after "Get Pro plan" in the Claude app for iOS?**

*I manage plenty of subscriptions on my iPhone and like to know the whole flow before I commit. Once I hit "Get Pro plan" in the Claude app, what's left?*

Only payment remains. After you tap "Get Pro plan" in the Claude app for iOS, follow the payment instructions to complete the in-app purchase. That is the final step of signing up for the Claude Pro plan on iOS. The earlier steps are opening the side menu, tapping the gear (or your initials or photo) at the bottom left, tapping "Upgrade" on the "Get more Claude" card in Settings, and tapping "Get Pro plan."